**Will you register the customer's key, or only the bucket?**

The answer decides how much access your organization needs on Claude Platform. Registering only a customer's own bucket takes organization access to Enterprise Frontier Safeguards (EFS). Registering the customer's key adds a second item to verify, which is access to customer-managed keys. In both cases, the person who performs the setup must hold the same role, Organization Admin.